**Does a system message overwrite my agent's system prompt?**

*I've avoided `system.message` in Claude Managed Agents because I figured it swaps out the prompt I configured, and I'd have to repeat all my base instructions in it. Is that right?*

That isn't how it works. In Claude Managed Agents (beta), the server appends the event's content to the session's system context as a `role: "system"` turn. The top-level system prompt is not replaced, so you have no need to copy it into the event.

The top-level prompt comes from the `system` field on the agent definition. That field is spelled `System` in the C# and Go SDKs and `system_` in the Ruby SDK.

On a model that supports the event, send only the new guidance, such as a revised constraint. It applies to the accompanying turn and all later ones.